**The Claude Academy course "Claude with Google Cloud's Vertex AI": an overview**

Claude Academy offers a course called "Claude with Google Cloud's Vertex AI". It is organized into eight topic modules, listed in this order:

1. Accessing Claude with the API
2. Prompt evaluation
3. Prompt engineering techniques
4. Tool use with Claude
5. Retrieval Augmented Generation
6. Features of Claude
7. Model Context Protocol
8. Agents and workflows

The opening module, Accessing Claude with the API, begins with lessons on accessing the API and on Vertex AI setup, then moves to making a request. Its remaining lessons deal with multi-turn conversations, system prompts, temperature, response streaming, controlling model output and structured data.

Agents and workflows is the last topic module. After an introductory lesson of the same name, it gives one lesson each to three kinds of workflow: parallelization, chaining and routing. Lessons on agents and tools and on environment inspection follow, and the final lesson before the quiz is titled "Workflows vs agents".

Every topic module closes with its own quiz, which accounts for eight quizzes. A final assessment quiz after the last module brings the course total to nine. The course outline ends with a completion badge, listed after that final assessment quiz.